An analyst at a retail chain packaged her team's forecasting routine for Claude, and colleagues loved it. Months later the Claude Enterprise admin, Ren, hears that many slightly different versions are circulating and wonders whether sharing was a mistake.

Sharing customizations has real value. A skill (a folder of instructions, scripts, and resources that packages a workflow) built by one member spreads a team's workflow in a form that is more uniform and often faster and higher quality. The risk is sprawl when sharing is ungoverned: tens of near-duplicate skills, untested workflows reaching teams that assume they were reviewed, or sensitive data exposed because a project, a workspace with persistent files, was shared organization-wide. Governance keeps the spread deliberate, and its core for Ren is deciding who is allowed to make and scale customizations.